A `before_id` request to the Compliance API Activity Feed returns the page adjacent to the cursor you pass, and repeated requests walk toward the present one page at a time. While a response has `has_more: true`, the client has not caught up. The pages still missing are the newer ones, between that response's `first_id` and the present, and they stay unread until the loop finishes or runs again. Save the cursor only after this check ends the loop:

```text
if not page.has_more: break
persist(cursor)
```